**Writing our onboarding checklist. Step 3 says "admin adds the new hire to the Claude Code workspace and generates their key." Correct?**

Replace that step with "new hire signs in to Claude Code with their Claude Console account." On Claude Platform, the sign-in does both jobs. The member is added to the organization's Claude Code workspace automatically, and Claude Code mints an API key in that workspace for that one user. The first member to sign in triggers creation of the workspace itself, and everyone after is added the same way. The key-generation half of your step isn't possible anyway, because the Console doesn't let anyone create keys manually in the Claude Code workspace.